`ANTHROPIC_API_KEY` wins over `ANTHROPIC_AUTH_TOKEN` when both environment variables are set, in the SDK and in the `ant` CLI. To call Claude Platform's Usage and Cost Analytics API (beta) with an access token, a developer therefore sets the token variable and clears the key variable:

```bash
export ANTHROPIC_AUTH_TOKEN="your-access-token"
unset ANTHROPIC_API_KEY
```

Direct HTTP requests work through headers. The token goes in an `authorization: Bearer` header, which takes the place of `x-api-key`.